**I work in HR and I'm wondering how a financial firm would even use Claude there. What did IG Group do?**

In IG Group's HR function, Claude helps managers stay aligned with the company's performance management approaches. It does this by generating feedback templates and by suggesting effective language for different scenarios. Olga Pirog, head of IG Group's Data and AI transformation team, said in Anthropic's case study that this seemingly simple use case gained traction. Several members of IG Group's executive committee use Claude to streamline performance reviews, and Pirog said they value it because it handles nuances well and saves time while keeping a high quality bar.